Whether a structured output schema is a dict or a class decides which argument to use in v1 of the Anthropic Python SDK. A class, such as an `Order` model, still goes to a helper through `output_format=`. A dict is handled differently than in `0.x`, on message methods and helpers alike: it must be nested under the `"format"` key of the `output_config` argument.

```python
# class, on a helper
client.messages.parse(..., output_format=Order)

# dict schema, on any message method or helper
client.messages.parse(..., output_config={"format": {...}})
```